`PreSkillShellCommand` is a blocking hook event in Claude Code. It fires before a skill's injected shell command runs, which happens while the skill is loading, and a hook on the event can block that command. In Claude Code, a hook is a user-defined shell command, HTTP endpoint, MCP tool call, LLM prompt or subagent that executes automatically at a lifecycle point.